Companies running German or European business software such as DATEV, Lexware, Personio, weclapp or Xentral can find ready-made Claude connectors for those products in AnythingMCP, a plugin in the Claude marketplace. The same category on its listing also covers easybill, Billbee, Shopware, ScopeVisio, Odoo, Bitrix24 and Deutsche Bahn. Separately, the headline of the AnythingMCP listing includes SAP among the systems that Claude can be connected to through the plugin.